Who made this application? A user who opens a partner's agent product should come away thinking of the partner, with no impression that the software is an Anthropic release. That outcome is what the branding guidelines for Claude Managed Agents, a beta feature of Claude Platform, ask partners to protect by maintaining their own branding. Claude Code and Claude Cowork are named specifically as products that an integration should not be taken for, and the same holds for anything else Anthropic makes.